**Reading the exchange behind a grade**

To judge whether a case was scored fairly, a reviewer of a Claude-powered app's eval needs to read what happened in it. With `/claude-api build-eval`, the route depends on the report type. Following a link from a case's row to a trace file is how the lite report works, and opening two or three traces is the suggested review. Seeing the system prompt, tool calls, tool results and response beside the grade and the judge's reasoning is what the Transcripts tab of the full `report.html` viewer provides.